The environment variable `AWS_BEARER_TOKEN_BEDROCK` blocks the Anthropic Terraform provider (beta) when the target is Claude Managed Agents on Amazon Bedrock, selected with `platform = "bedrock"`. While the variable is set, the provider stops, so it is cleared before Terraform starts:

```sh
unset AWS_BEARER_TOKEN_BEDROCK
terraform apply
```

There is also a rule about the AWS identity behind the run. Terraform has to run as an IAM role, and an IAM user isn't the identity to use.